The coding agent reports back to a bakery-ordering chatbot's developer: the freshly built eval stopped immediately with exit code 2. She wonders whether the agent should debug it or simply add whatever flag makes it go away.

Neither applies. The eval was built on `runner-scaffold.mjs` from the Claude API skill, and that script includes a harness-integrity gate, a check tied to a recorded sha of the files that make up the eval harness. On the first run nothing has been approved, so exiting with 2 is the expected behaviour.

The gate clears once the script has been run one time with `--approve-harness`, which records a sha of the runner, any lockfile beside it or in the directory it is run from, and `_state.json.harness_paths`. That flag belongs to the human user. The agent's part is to tell her it is needed, and she passes it herself.